Claude Tag, in Anthropic's Slack analytics deployment, queries the data warehouse as a service account, not as the human who asked the question. Anthropic's data team considers this the right design because Slack users then don't need direct warehouse credentials. The consequence is that everyone who can mention the bot has the bot's data access, and there is no per-user row-level security. In August 2026 the team recommended permissioning the account deliberately, warning that it is "easy to get wrong and hard to undo."